The Model fallback capability described here applies to self-hosted Claude Managed Agents. In that setup, your own server can request a fallback model for you. A fallback model is one that can take over a request after a refusal, which is a decline by a safety classifier. In Managed Agents, a refusal ends the turn and idles the session, and the `session.status_idle` event reports it.